**Checking whether an external key config works with the customer's KMS**

To find out whether an external key config works, a Claude API caller can have it tested against the customer's KMS, or key management service. The test runs an encrypt/decrypt roundtrip. It is triggered by a `POST` to the config's path with `/validate` appended:

```
POST /v1/organizations/external_keys/{external_key_id}/validate
```

This beta organization endpoint is listed in the Claude API reference as Validate External Key.